**Which analysis tools come with the BlackRock Advisor Center connector for Claude? Exact names, please.**

The listing in the Claude marketplace shows seven tools whose names begin with `analyze_`:

- `analyze_characteristics`
- `analyze_esg`
- `analyze_fund_health`
- `analyze_opportunities`
- `analyze_portfolio`
- `analyze_risk`
- `analyze_scenarios`

Two more analysis tools follow a different naming pattern: `compare_performance` and `project_wealth`. These nine are part of the 24 tools on the BlackRock Advisor Center listing. The rest include portfolio tools such as `create_portfolio`, model tools such as `list_models`, and search tools such as `search_products`.